The gateway requirements for Auto mode checks in Claude Desktop name four parts that an LLM gateway must pass through unchanged wherever they appear:

- the `dangerous-tool-use` beta value (`dangerous-tool-use-2026-09-03` or `dangerous-tool-use-2026-10-15`) in the `anthropic-beta` request header
- the `safeguards` field in the request
- the `safeguard_results` field in the response
- the `id` of each `tool_use` content block

The model provider's review of actions depends on them. Sessions in the Claude tab in **Manual** mode send these same parts.